**Q: Zoom Meeting SDK on Linux is misbehaving. What do I check, and in what order?**

The Zoom plugin for Claude, kept in Anthropic's knowledge-work-plugins repository, has a Meeting SDK Linux preflight runbook intended for use before deep debugging. It works through five confirmations and then two diagnostic steps:

1. Confirm the integration surface.
2. Confirm the required credentials.
3. Confirm the lifecycle order.
4. Confirm event and state handling.
5. Confirm cleanup and upgrade posture.
6. Run the quick probes, which are short checks on init/auth, join/start and media controls.
7. Use the fast decision tree, which maps symptoms such as 401 errors to likely causes.

The runbook's title bills it as a 5-minute preflight.